Exporting cloud session transcripts for electronic discovery or data loss prevention takes two steps in a Claude Enterprise organization: collect the sessions' metadata, then read each conversation by its ID. Neither step changes any data. The credential matters, because an Admin API key beginning `sk-ant-admin01-` is refused with 403 Forbidden; the `x-api-key` header must hold a Compliance Access Key scoped to `read:compliance_user_data`. The Compliance API handles the first step at `GET /v1/compliance/apps/sessions/remote` and the second at `GET /v1/compliance/apps/sessions/remote/{session_id}/messages`.